The lift-pass vendor for a ski resort has issued a new password, and the old one expires on Friday. The resort's developer expects to delete Claude's stored login and rebuild it.

An update is enough. In the Claude Tag API (beta, Claude Enterprise organizations only), a secret sent in `auth` replaces the stored one. Send it to `POST /v1/organizations/claude_tag/bundles/{bundle_id}/credentials/{credential_id}`, along with the credential's existing `type`. For this `basic` credential, the secret is both values:

```json
{
  "auth": {
    "type": "basic",
    "username": "resort-ops",
    "password": "NEW_PASSWORD"
  }
}
```

The other types have their own secret fields. A `bearer` credential needs `headers` with every header and its value, `gcp_service_account_key` needs `key`, and `oauth2_jwt_bearer` needs `private_key`. If a change in claude.ai has made the credential read-only, the API can't rotate its secret.